A Compliance API request can be well formed and still be refused: a parameter is rejected, a header is rejected, or the organization does not have the Compliance API enabled. All three situations produce the status 400 Bad Request. A client should keep such a request out of its automatic retry loop, because something has to change first. The response message names the cause, and the request is sent again once that cause is corrected.